Four dashboard operations in Sumo Logic can be requested from Claude in natural language. A new dashboard is made with `dashboards___createDashboard`, an existing one is retrieved with `dashboards___getDashboard`, dashboards are listed with `dashboards___listDashboards`, and changes are applied with `dashboards___updateDashboard`. These tools form the Dashboards capability of the Sumo Logic plugin in the Claude marketplace.